A weather-blog developer wants an agent to download public forecast data, run plotting scripts and save charts. He owns no servers and has been running everything on a laptop that sleeps at night.

Where the work executes is decided by the environment in Claude Managed Agents (beta). An environment is the configuration for where sessions run, a session being a live agent instance working on a task. There are two choices:

* An Anthropic-managed cloud sandbox, which is secure and comes with preinstalled packages and network access.
* A self-hosted sandbox on infrastructure that you control, suited to compliance or data-residency requirements.

With data to fetch and no machines of his own, he picks the cloud sandbox. He creates the environment after creating his agent, then starts a session that references both.